A build engineer runs Claude Code from scripts with the `-p` flag on a set of fresh machines. On her own laptop, Anthropic's official plugin catalog appeared by itself, but on the scripted machines it never does.

That difference is expected. The official marketplace, `anthropics/claude-plugins-official`, registers itself only in an interactive terminal session, and even there only when the `strictKnownMarketplaces` allowlist permits it. A `-p` run never registers it, and neither does a terminal attached to a cloud session.

Administrators should therefore register it explicitly in managed settings, the policy that every machine in the organization reads:

```json
{
  "extraKnownMarketplaces": {
    "claude-plugins-official": {
      "source": { "source": "github", "repo": "anthropics/claude-plugins-official" }
    }
  }
}
```

If the organization sets an allowlist, it has to match this source too, or Claude Code refuses to register the marketplace.